**Q: Which parts of the Claude Platform can emit OTel traces, and am I stuck with one particular viewer?**

Three parts of the Claude Platform can send OpenTelemetry (OTel) traces: Claude Managed Agents, the Messages API, and Anthropic SDKs. You are not tied to a specific viewer, because the traces can go to any OTel tool. Once they arrive there, you can follow each step your agents take. Anthropic announced this capability on October 14, 2026, as agent observability on the Claude Platform.